The status tile on a bicycle manufacturer's IT wallboard shows only "Forbidden." It is meant to display the Claude Enterprise settings in force for the design division, and the developer has confirmed that the URL is right.

The tile calls the Compliance API's effective organization settings endpoint, `GET /v1/compliance/organizations/{org_uuid}/settings`. That endpoint returns 403 Forbidden to a key that lacks the `read:compliance_org_data` scope, so the key's scopes are the thing to check. A key with `read:compliance_org_settings` as its only scope looks suitable by name, but that scope is retired and the key gets the same 403.

For a key holding only the retired scope, the fix is to create a new Compliance Access Key with `read:compliance_org_data` and put it in the `x-api-key` header. The key type matters too: an Admin API key (`sk-ant-admin01-...`) also returns 403 Forbidden here.